**Our coordinator has spun up a lot of helpers over a long session, most of them now sitting quiet. How do we free room for new ones?**

Archive the threads you no longer need. A Claude Managed Agents (beta) session allows at most 25 child threads, and an idle one keeps its slot until it is archived. The request is `POST /v1/sessions/{sid}/threads/{tid}/archive`, or in the Python SDK:

```python
client.beta.sessions.threads.archive(thread_id, session_id=session_id)
```

Two kinds of thread are exempt from the 25: advisor threads, which serve an advisor the agent consults mid-turn, and threads that belong to a dynamic workflow run. Archiving those gains you nothing against this cap. A workflow run's threads are easy to skip when choosing what to archive, because they have a non-null `workflow_run_id`.